# How to Subscribe a Zoom General App to RTMS Meeting Events

The partner-built Zoom plugin for Claude, kept in the GitHub repository anthropics/knowledge-work-plugins, includes an RTMS webhooks reference. RTMS is the Zoom stream that an app connects to over WebSocket, and webhook events tell the app when a stream is ready and when it ends. For Zoom Meetings the app type is a General App, the start event is `meeting.rtms_started`, the stop event is `meeting.rtms_stopped`, and the payload identifies the meeting by `meeting_uuid`.

**Create the event subscription in Zoom Marketplace**

1. Open your app settings.
2. Navigate to **Features** → **Access**.
3. Turn on **Enable Event Subscription**.
4. Click **Add Event Subscription**.
5. Enter the URL of your webhook endpoint.
6. Search for "rtms" and select `meeting.rtms_started` and `meeting.rtms_stopped`. Add `webinar.rtms_started` and `webinar.rtms_stopped` if the app uses webinars.
7. Click **Done**, and then click **Save**.

**Add the required scopes**

Scopes live on a different screen from event subscriptions. Go to **Features** → **Scopes** → **Add Scopes** and search "rtms" again. The plugin's reference lists four required scopes for meetings, one for each kind of content:

| Scope | What it gives access to |
|---|---|
| `meeting:read:meeting_audio` | Meeting audio |
| `meeting:read:meeting_video` | Meeting video |
| `meeting:read:meeting_transcript` | Transcripts |
| `meeting:read:meeting_chat` | Chat messages |

Both halves of the setup start under **Features**: the **Access** page holds the event subscription, and the **Scopes** page holds the permissions.